Mei added a ticket-tracker tool to Claude Desktop on her laptop and gave it an access token. She now connects to a shared staging machine over SSH and wants to know whether the token travels there.

That depends on where she put it. A local MCP server that a user adds under **Settings > Developer** runs on the host in an SSH remote session, so Claude Desktop sends the host what starts it: the server's command, its arguments, and some environment variables. Only variables whose names start with `MCP_`, or that are among a few fixed logging and runtime names such as `DEBUG` and `NODE_ENV`, are sent.

A token in an argument or in an `MCP_` variable therefore reaches the staging machine. A variable with any other name, such as `TRACKER_TOKEN`, isn't sent. Mei should review both the arguments and the variable names before connecting.